# Design note: what may be omitted from TypeScript Agent SDK config objects

Several configuration types in the TypeScript Agent SDK have optional fields, and leaving one out means something different in each place.

**The `type` field of an MCP server.** `McpServerConfig` is a union of `McpStdioServerConfig` (`"stdio"`), `McpSSEServerConfig` (`"sse"`), `McpHttpServerConfig` (`"http"`) and `McpSdkServerConfigWithInstance` (`"sdk"`, for an in-process server). The stdio member is the only one whose `type` is optional. A `command` string alone makes it complete, with `args`, `env`, `timeout` and `alwaysLoad` available when needed. The SSE and HTTP members insist on both `type` and `url`, and leave `headers`, `timeout` and `alwaysLoad` optional. These are the smallest valid forms, with placeholder names and addresses:

```typescript
mcpServers: {
  local: { command: "my-mcp-server" },
  events: { type: "sse", url: "https://example.com/sse" },
  api: { type: "http", url: "https://example.com/mcp" }
}
```

In these types `args` is a `string[]`, `env` and `headers` are `Record<string, string>`, `timeout` is a number and `alwaysLoad` is a boolean.

**The preview format of a built-in tool.** In `ToolConfig`, which holds settings for built-in tool behavior, an absent `askUserQuestion.previewFormat` means the feature is off: Claude emits no previews. Setting it to `"html"` or `"markdown"` opts into the `preview` field on `AskUserQuestion` options and names the format of its content.

**The policy list of an in-process server.** An in-process server's config can carry a `tools` list of per-tool permission policies (Agent SDK v0.3.301 or later). When that config goes to `setMcpServers()` in a running session, an absent `tools` key preserves whatever policies are in force. An empty array is not equivalent, as it removes all of the server's policies, and an array with entries takes the place of the existing ones.